SVID is short for SPIFFE Verifiable Identity Document, and a JWT-SVID is one in the form of a short-lived JSON Web Token. Idira Secure Workload Access (SWA) issues JWT-SVIDs, each carrying the workload's SPIFFE ID. A node group inside an SWA trust domain assigns that ID. For Claude API access through Workload Identity Federation, the JWT-SVID is what the workload exchanges for an Anthropic access token.